A swimming coach wants to generate a simple one-page certificate from code: two lines of text and a rule beneath them. For basic PDF creation, Anthropic's `pdf` skill in the anthropics/skills repository uses the canvas of the Python library reportlab, on which text and lines are drawn at coordinates.

```python
from reportlab.lib.pagesizes import letter
from reportlab.pdfgen import canvas

c = canvas.Canvas("hello.pdf", pagesize=letter)
width, height = letter

c.drawString(100, height - 100, "Hello World!")
c.drawString(100, height - 120, "This is a PDF created with reportlab")
c.line(100, height - 140, 400, height - 140)
c.save()
```

`canvas` comes from `reportlab.pdfgen` and `letter` from `reportlab.lib.pagesizes`. `drawString` takes x, y and the text, and `line` takes two pairs of coordinates. The example computes vertical positions from the page height, as in `height - 100`. Finally `save()` writes the file. The coach swaps in her own wording.